**Halfway through a multi-action turn my VM's keyboard input died. I was planning to mark the entire turn as failed. Is that the right way to report it to Claude?**

Report each action separately. With `computer_toolset_20260801` on the Messages API, a failure inside a batch (several `tool_use` blocks in one response) means you stop and leave the remaining blocks unexecuted, yet every block still gets a `tool_result`. Actions that succeeded before the failure keep their normal results. The one that broke gets `is_error: true` and text describing the problem:

```json
{"type": "tool_result", "tool_use_id": "toolu_01Ppr3sZ3TnE9m6VUu4RyH2K", "toolset_name": "computer", "is_error": true, "content": "Typing failed: keyboard input is unavailable."}
```

Every later block gets `is_error: true` with exactly `Not executed: an earlier computer action in this turn failed.`